**Once I ask Claude for a SumUp integration with the SumUp plugin installed, I gather it picks an approach and then takes me through the whole build, not only the first step. Correct?**

Yes, that matches how the SumUp plugin's marketplace listing describes it. The listing says the plugin does three things in response to a request for a SumUp integration. It identifies the right integration path for what you asked. It walks you through the implementation end-to-end. And it provides endpoint specifications that come with retry and error handling. A request such as "Integrate SumUp card payments into my Android POS app" is one of the listing's examples of how to set that process going in Claude.